**Q: "Context rot" in Claude Code. Meaning?**

Anthropic's guide "Using Claude Code: session management and 1M context" (April 15, 2026) uses context rot to name the observation that model performance degrades as context grows. Context here is everything the model can see when producing a response: the system prompt, the conversation, tool calls and their outputs, and files read.

The guide gives two causes. Attention is spread over a larger number of tokens, and older content that is no longer relevant begins to distract from the current task. It describes the effect of using context on performance as slight.